A support trainer is assembling lessons from good customer calls. For each call he wants both the recording to play and the written text to hand out, and he assumes that one download will deliver both.

The Zoom Phone API handles them as two downloads. The endpoint inventory in the partner-built Zoom plugin for Claude (anthropics/knowledge-work-plugins) lists one endpoint for the phone recording and another for its transcript, and their paths take different identifiers:

```
GET /phone/recording/download/{fileId}                   phoneDownloadRecordingFile
GET /phone/recording_transcript/download/{recordingId}   phoneDownloadRecordingTranscript
```

The recording comes from `phoneDownloadRecordingFile`, whose path parameter is `fileId`. The transcript comes from `phoneDownloadRecordingTranscript`, whose path parameter is `recordingId`. His script therefore makes two GET requests against the base URL `https://api.zoom.us/v2`, putting a `fileId` in the first and a `recordingId` in the second.